The design-playground template in the Playground plugin's playground skill (GitHub repository anthropics/claude-plugins-official) specifies how color decisions are controlled in a playground, which is a self-contained HTML page with controls, a live preview and a copyable prompt. Colors are adjusted with three sliders, one each for hue, saturation and lightness. Shadow color and accent color are the template's examples of such decisions.